Should a test suite assert on the wording of an API error once it targets Claude instead of OpenAI? It should not. The shape of the error stays consistent with the OpenAI API, yet the detailed message text differs from OpenAI's, so string comparisons written for OpenAI are unreliable. Anthropic's advice for the Claude API's OpenAI SDK compatibility layer is to limit error messages to two uses: writing them to logs and reading them while debugging.